Daniel leads an enablement program at an insurance company on Claude Enterprise, where he is an Admin. Login counts tell him people show up, but leadership wants to know what they do with Claude and what comes out of it.

Two sections of the Overview page in Claude usage analytics, available on Team and Enterprise plans, address this. "How are they using Claude?" shows adoption level, product stickiness, skills (with cost per use and number of uses), and connectors (with the number of users plus counts of read and write actions). It also includes "How agentic is their work?", which is in beta. "What are the results?" reports output: PRs created, designs created, file operations, conversations, MCP writes and estimated time saved. Daniel can use the first section to describe behavior and the second to describe outcomes, keeping in mind that Enterprise Admins can view all analytics except Spend.